**Which format to use when writing text to Linear**

Text sent to Linear for an issue description, a comment, a document or a project status update should be written as Markdown. Although Linear also keeps a ProseMirror representation called `descriptionState`, the `linear-api` skill in Anthropic's claude-tag-plugins repository recommends leaving the conversion to Linear. The four GraphQL fields that hold Markdown are `ProjectUpdate.body`, `Document.content`, `Comment.body` and `Issue.description`.